**Q: Plugin won't load in Claude Code. Is there any machine-readable way to see why?**

Run `claude plugin list --json` and look at that plugin's object. Load errors appear as strings in `errors`. Warnings that aren't load errors, such as authoring issues or packages that aren't installed, appear as strings in `notes`.

A script can use the structured versions. `errorDetails` has one object per `errors` entry, with a diagnostic `type` and the names involved, such as the plugin, marketplace, server, or file. `noteDetails` provides the same kind of object for each `notes` entry.

From Claude Code v2.1.349, some `errorDetails` objects also include `cause`, which names what went wrong, for example `not-enabled` or `not-cached`. Not every object has it, so treat it as optional.